Citations are a Claude feature that an application turns on so its users can verify answers. With citations on, a person reading Claude's response can check it against the documents the application provided. An app that answers questions about a company handbook, for instance, lets its users compare Claude's answer with the handbook itself. The Claude Academy course on giving Claude the right context covers citations.